A build engineer wants to tidy a CI workflow in Anthropic's TypeScript SDK, reword part of the contributor guide, and commit a couple of files that changed in his working copy. The CLAUDE.md of anthropics/anthropic-sdk-typescript gives him reason to hold back on each.

The code generator writes more than SDK code. It also writes `REVIEW.md`, all of CLAUDE.md except "This repository's own rules", and workflows under `.github/workflows`. Contributors should avoid editing such a workflow, because a change tends to conflict with the next codegen push, the next delivery of generator output. A change to CLAUDE.md outside "This repository's own rules" belongs in the generator.

The guide also says not to commit `.stats.yml`, `scripts/mock-spec.json.gz` or any other file only the generator writes, since they conflict with the next codegen push. He leaves those files out of his commit.